**Q: Before I connect this, I'd like to confirm my understanding. GleanMark can't file an application or spend money through Claude, right? Does it write anything anywhere?**

You have it right: with the GleanMark plugin for Claude, nothing is filed, edited, deleted or paid for. It does write in one limited way. Four research tools save their analysis to your GleanMark account so that you can reopen it later:

- prosecution history analysis
- TTAB proceeding analysis
- Office Action research
- TTAB pleading research

TTAB is the Trademark Trial and Appeal Board. Apart from those four, every GleanMark tool only reads. The plugin is therefore not strictly read-only, but the only thing its tools store is that saved analysis in your account.